`system` holds an agent's system prompt in Claude Managed Agents (beta). It is an optional string at the top level of the CreateAgent body, limited to 100,000 characters. Beside it, the optional `description` string stops at 2048 characters. `metadata` takes no more than 16 pairs, where each key is 64 characters or fewer and each value is 512 characters or fewer.

```json
{
  "name": "triage-agent",
  "model": "claude-opus-5-6",
  "description": "Sorts incoming bug reports.",
  "system": "Label each bug report by component.",
  "metadata": { "team": "support" }
}
```